**Which level matches my old thinking budget?**

Don't work it out from the number. A developer moving from Claude Opus 4.6, 4.5 or 4.1 may be tempted to map a large `budget_tokens` value to a high setting and a small one to a low setting. For Claude Opus 5.6, which rejects budgets, measure instead: take real tasks from the application, start in the middle, and compare several settings. The setting to vary is `output_config.effort` in the Messages API, which accepts `low`, `medium`, `high`, `xhigh` and `max`, with `medium` as the initial choice.